Accountants at a small firm draft invoices through an assistant, and each signs in with their own account. The draft's reference code appears in the chat, and people paste it to one another. The firm's developer considers hiding or scrambling the code.

He does not need to keep it secret. The code is an explicit state handle, a server-minted identifier that the model passes between tool calls, as described for the Model Context Protocol (MCP) in SEP-2567 (created 2026-03-11, Final status). For authenticated servers, the SEP recommends the posture taken by Google Doc IDs and GitHub PR numbers: the ID identifies the resource, and the auth context on the request determines access.

In practice, his server validates `(handle, auth_context)` on every call. A server that does so is unaffected by handle exposure. This is guidance and not a protocol requirement, and unauthenticated servers need different precautions.